**`claude plugin validate` for shader mods**

`claude plugin validate` is a Claude Code CLI command that checks a mod's directory, including the shader file behind an animated Desktop app backdrop. Run from `~/.claude/skills/` on a mod named `glow`, it prints `shader hooks/glow.ts: runs on any GPU` when the shader passes, or names the line that has an error. The check is optional. The CLI has its own version number, and one older than v2.1.326 reports `"ui.pointer" is not an event`; update it and rerun the command.

```bash
claude plugin validate ./glow
```